**Q: I've had `verbose` turned on forever to see complete tool output in Claude Code, but now it seems ignored. I thought it overrode everything?**

It doesn't override `viewMode`. The `verbose` setting shows full tool output in place of truncated summaries. `viewMode` is a separate Claude Code setting that starts every session in one of three views: default, verbose or focus. When both keys are set, `viewMode` takes precedence over `verbose`.

Check your settings for a `viewMode` entry. Both keys are allowed in any settings file, so look at `~/.claude/settings.json`, `.claude/settings.json`, `.claude/settings.local.json` and any managed settings from your organization. If `viewMode` selects the default or focus view, that choice wins. Remove it, or have it select the verbose view.